**Q: Development Partner Program: retention period? And is the training data tied to our other customer info?**

Up to two years, and no. The Development Partner Program is Anthropic's optional program in which eligible organizations share their Claude Code sessions, specifically Claude Code input and output tokens from the first-party Claude API. Anthropic stores the shared data securely for up to two years. Data that Anthropic uses for model training is not associated with other customer information. Keep in mind that the storage period continues to apply after an organization leaves the program: you can exit at any time, but what you provided before leaving is still stored for up to two years.